Three rules apply when the Compliance API is unable to read tags for a local session, meaning a session run on a user's machine. Never retry sooner than the seconds stated in the `retry-after` header. Lengthen the wait exponentially if the failure comes back. Resend the same `page` cursor without advancing it. Because this 503 shares the `overloaded_error` type with three other local session conditions, identify it by the words `tags of one or more sessions` in its message.